**Only a `requested` line, with actions shown as `Blocked` (Claude Desktop, LLM gateway)**

`cli_api_auto_mode_server_check` lines in `cli-diagnostics-log.txt`, part of Claude Desktop's diagnostic report, record the model provider's review of Auto mode actions on an LLM gateway. When a test leaves only a `requested` line and Claude's actions show as `Blocked`, the session couldn't read the provider's verdicts (its decisions on each action), or the response ended before they arrived. If `cli_stream_failed` lines are also present, look at streaming and timeouts. Without them, handle it like the `server_unrecognized_result` reason and compare what the gateway returned to the client with the Auto mode check requirements.